**Why a Claude Code hook may get far less than 10 minutes**

Ten seconds is all a `MessageDisplay` hook gets by default in Claude Code, and 30 seconds is the default on four other events: `UserPromptSubmit`, `Interrupt`, `PreModelSwitch` and `PostModelSwitch`. These shorter values replace the standard 10-minute allowance for the `command`, `http` and `mcp_tool` hook types. (`SessionEnd` differs again, with its hooks sharing 1.5 seconds unless configured longer.) A hook that needs a different limit states it in seconds in its own `timeout` field.